**A connector is missing from a self-hosted Claude Code session**

If you expect to use a tool such as Slack or Linear in a Claude Code session on a self-hosted runner and it isn't listed, check whether it was ever connected. Sessions in self-hosted environments (public beta, Team and Enterprise plans) leave out any claude.ai connector that hasn't been connected yet. The fix has two steps: make the connection, and then begin a new session so that the newly added connector is picked up. The place to make that connection is claude.ai Settings.